`aws_region` and `workspace_id` are the two arguments to inspect after the Anthropic Terraform provider reports `Cannot tell whether the resource exists` on Claude Managed Agents on Amazon Bedrock. Confirm that your account has Claude Managed Agents in that region and that the project exists, then repeat the command that failed. Reserve `terraform state rm` for a resource that is actually gone.

```hcl
provider "anthropic" {
  platform       = "bedrock"
  aws_region     = "us-east-1"           # check this
  aws_account_id = "123456789012"
  workspace_id   = "proj_01AbCdEf23GhIj" # and this
}
```